`len(block.text.split()) * 1.3` is the Claude Cookbook's rough estimate of the tokens in a `text` block: its word count multiplied by 1.3. Summed over all `text` blocks of a response, it approximates the final answer's size. Subtracting that from `response.usage.output_tokens`, which covers thinking plus answer, approximates what Claude Sonnet 5.5 spent on extended thinking. Being based on words, the result is not exact. In this Python code, `response` comes from `client.messages.create`.

```python
final_answer_tokens = sum(
    len(block.text.split()) * 1.3  # Rough estimate
    for block in response.content
    if block.type == "text"
)
print(response.usage.output_tokens - int(final_answer_tokens))
```